**Answers without preambles or parsing**

An application may find that Claude's free-text answers open with introductory sentences, or that code has to pick the needed values out of prose. In either case, a format described in the prompt can be replaced with one that is enforced through a schema. The Claude API feature for enforcing a response's shape this way is structured outputs.